Claude Tag read-only mode stops most manual changes to Claude Tag in claude.ai and Slack, but not every one. It has exceptions. One example involves Claude Tag Bundles, which give Claude access to things such as repositories: people can still edit what a Bundle holds while the mode is on. The mode supports pipelines that use the Claude Tag API (beta, Claude Enterprise organizations only).